**`gh api repos/OWNER/REPO --jq '.id, .owner.id'` for federation rules**

This GitHub CLI command looks up two values: the repository's ID and its owner's ID. They fill the `repository_id` and `repository_owner_id` claims in the `match` of a Claude Admin API workload identity federation rule for GitHub Actions. All claim values in `match` are strings, so each ID must be wrapped in quotes when it is pasted into the Python call `client.beta.organization.federation.rules.create()`.

```bash
gh api repos/OWNER/REPO --jq '.id, .owner.id'
```

```python
"claims": {"repository_id": "<repo-id>", "repository_owner_id": "<owner-id>",
           "ref": "refs/heads/main", "event_name": "push"}
```